**Q: Writing a parser for the Claude Connector Request Blocks list. What does the response look like?**

The List Connector Request Blocks endpoint in the beta Connectors API (Claude Enterprise only) returns two top-level fields: `data`, an array of `BetaConnectorRequestBlock` objects, and `next_page`, the pagination token. Each block has three fields: `type`, which is always `connector_request_block`; `created_at`, the time the block was last set; and `directory_connector`, the connector that members are blocked from requesting in claude.ai.

```json
{
  "data": [
    {
      "created_at": "2019-12-27T18:11:19.117Z",
      "directory_connector": {
        "id": "id",
        "description": "description",
        "directory_url": "directory_url",
        "name": "name",
        "type": "directory_connector",
        "url": "url"
      },
      "type": "connector_request_block"
    }
  ],
  "next_page": "next_page"
}
```